An organization applies or lifts a connector request block through one path, /v1/organizations/connector_request_blocks/{directory_connector_id}, where the last segment is the directory connector ID. A POST there sets the block and yields a `BetaConnectorRequestBlock`. A DELETE there removes it and yields a `BetaDeletedConnectorRequestBlock`. In Anthropic's TypeScript SDK, these two operations are in beta and are named `client.beta.organization.connectorRequestBlocks.set` and `client.beta.organization.connectorRequestBlocks.delete`.

```ts
// POST
client.beta.organization.connectorRequestBlocks.set(directoryConnectorID, { ...params })
// DELETE
client.beta.organization.connectorRequestBlocks.delete(directoryConnectorID, { ...params })
```